A startup's only infrastructure developer ran a destroy on the company's inference-data storage, saw the API refuse the delete, and assumed nothing had changed. Now she would like to attach the storage to a workspace again.

She should first read `status.draining.removal_started` on the `anthropic_beta_external_storage` data source of the Anthropic Terraform provider, which is in public beta. External Storage is a bucket in the organization's own cloud account, and Anthropic writes inference data to it from each attached workspace. The API refuses to delete storage that is in use, but on `draining` storage a refused delete can start a removal.

The Boolean is true once a delete has started removing the storage, and that removal can't be undone. If she finds it true, the storage can't be attached anymore. Another delete, which in Terraform means another destroy, finishes the removal.